**Group HD in Zoom Meetings works on phones as long as you settle for 720p, right?**

No. The Zoom plugin's HD video resolution guide lists mobile as unsupported for Group HD at 720p and at 1080p alike, so lowering the target resolution doesn't help. Two view conditions also apply at both resolutions: full-screen mode is required, and active speaker mode is required. These requirements cover Group HD in Zoom Meetings, the meetings product, and the guide marks them as not applying to the SDK. A participant who wants Group HD therefore needs to be off mobile, in full screen, and in active speaker mode.